`client_id` belongs on every managed identity token request, according to Azure's recommendation. In the form `client_id=<IDENTITY_CLIENT_ID>`, it selects one identity when an Azure resource has more than one user-assigned identity. Omitting it breaks Claude API federation in one of two ways. If a system-assigned identity is enabled, the request silently falls back to it, and the token fails the Anthropic federation rule's match on `oid` (the identity's object ID). If none is enabled, the request fails outright once a second user-assigned identity is attached.